# Review: a permission set for Claude Desktop on 3P on Amazon Bedrock

A colleague is preparing in-app AWS sign-in for Claude Desktop on 3P and submits an IAM Identity Center permission set with this inline policy:

```json
{
  "Version": "2012-10-17",
  "Statement": [{
    "Effect": "Allow",
    "Action": ["bedrock:InvokeModel"],
    "Resource": "*"
  }]
}
```

The accompanying note reads: "Session duration 12 hours, so users sign in less often. Not assigned yet."

**Comment 1: an action is missing.** The minimal policy for Amazon Bedrock inference allows two actions. Replace the draft with:

```json
{
  "Version": "2012-10-17",
  "Statement": [{
    "Effect": "Allow",
    "Action": [
      "bedrock:InvokeModel",
      "bedrock:InvokeModelWithResponseStream"
    ],
    "Resource": "*"
  }]
}
```

**Comment 2: the value is fine, but the reasoning is wrong.** The permission set's **Session duration** belongs between 8 and 12 hours, so 12 is in range. That setting determines how long each set of temporary AWS credentials lasts before the app requests a new set from IAM Identity Center. It has no control over how often users sign in. Sign-in frequency follows the access portal session duration, so please correct the note.

**Comment 3: finish the assignment.** In IAM Identity Center, assign the permission set to the AWS account that hosts Amazon Bedrock, and add the users or groups who should have access.

**Comment 4: the scope is right.** In-app AWS sign-in and the named-profile approach both rely on IAM Identity Center to issue per-user AWS credentials, so both call for a permission set. A deployment that chose the bearer token or identity provider sign-in would skip creating one.